**My MCP client has a homegrown feature that isn't part of the spec yet. Where do I advertise it?**

The `experimental` field of `ClientCapabilities` exists for this. In Model Context Protocol (MCP) version 2026-07-28, `ClientCapabilities` is the object that describes what a client supports, and its optional `experimental` field lists experimental, non-standard capabilities. Its type is a map from string keys to JSON objects:

```ts
experimental?: { [key: string]: JSONObject };
```

Each capability gets a string key, and the value under that key is a JSON object. For example:

```json
{
  "experimental": {
    "myFeature": {}
  }
}
```

The key `myFeature` is a made-up placeholder. Because the field is optional, a client with no non-standard features can leave `experimental` out.